**I've got text sitting in a PHP variable after a database query. How can I send it to Claude as a named file?**

Build the upload with `FileParam::fromString()`, the Anthropic PHP SDK's option for content that is already in memory. It takes the content, a filename and a content type, and the result goes in the `file:` argument of the Files API upload call:

```php
use Anthropic\Core\FileParam;

$file = $client->files->upload(
    file: FileParam::fromString($content, 'name.txt', contentType: 'text/plain'),
);
```

Here `$content` is your variable and `'name.txt'` is the name given to the upload. The returned `$file->id` is what you reference in a Claude message. For a file on disk, `FileParam::fromResource()` with an `fopen()` handle is the matching choice. `$client->files` needs SDK 0.43.0 or later and no beta header.